Users who never touch an optional integration should not have its dependency added for them, and a user who does reach code needing a missing optional package should get an error stating which package to install. More broadly, a new runtime dependency is accepted only when absolutely necessary. These are the dependency rules for contributors written in `CLAUDE.md`, the project file of Anthropic's `anthropic-sdk-typescript` repository.